A corporate treasurer must show lenders where the money for an acquisition will come from and what it will be spent on, with nothing left off either list.

The merger-model skill in Anthropic's anthropics/financial-services repository (investment-banking plugin) handles this in Step 3 with a sources and uses table. Sources are the funding, and uses are the spending. The skill lists three sources and four uses, and each side carries a total:

| Sources | Uses |
|---|---|
| New debt | Equity purchase price |
| Cash on hand | Refinance target debt |
| New equity issued | Transaction fees |
| | Financing fees |
| **Total** | **Total** |

Each item has a dollar column beside it. The treasurer should note that the uses extend beyond paying the target's shareholders: refinancing the target's debt, transaction fees and financing fees each appear as separate lines.